After an operator turns on web tools for a self-hosted Claude Managed Agents server, what any one agent may read on the web depends on that agent's configuration. The hosted Claude Managed Agents service behaves the same way. The controls at work are the web search and web fetch restrictions that belong to each individual agent, covering its use of the `web_search` and `web_fetch` tools.